`examples-bank.md` is a reference file in launch-your-agent, Anthropic's Claude Code skill for building on Claude Managed Agents. It lists seven archetypes, or starter agent patterns, to offer founders: Data analyst, Ops responder with approval, Document-producing analyst, Engineering agent (issue → PR), Assistant that remembers your users, Recurring compliance / digest scan, and Specialist team. The file says every one traces to an official Anthropic cookbook, doc or blog. Each entry gives a v0 (the first version to build today), the cookbook or doc behind it, and natural next directions.